Both kinds of Opus upgrade can shift behavior without any edit to the token-spending setting. Coming from Claude Opus 5.5, an unchanged level produces a different amount of thinking. Coming from Claude Opus 5 or an earlier Opus model, code that relied on the `high` default now lands one level lower, at `medium`. For these reasons, a move to Claude Opus 5.6 includes retesting the effort level.